Phase 2 (Interview) of Anthropic's On-Call Kit is where humans make the policy decisions, and its output is a completed `ONCALL.md`. In the kit's fictional web-shop example, paging thresholds were set by reviewing suggestions mined from history: the decline-rate suggestion was accepted and the latency one was tightened. Both routing conflicts were resolved in favor of who actually responds, deploy windows were bound to the release channel, and the read-only guarantee was confirmed.